**Q: A dozen of us SSH into one shared Linux machine from Claude Desktop. How do I give everyone the same skills? Do I install them on each laptop?**

Install them on the host, not on the devices. For Claude Desktop SSH remote sessions, an administrator gives every user of a Linux host the same skills by placing each skill at this path on that host:

```
/etc/claude-code/.claude/skills/<skill-name>/SKILL.md
```

Replace `<skill-name>` with the skill's name, so that each skill has its own folder containing its `SKILL.md` file. The Claude Code engine runs on the host in a remote session, and this location covers all of that host's users.